**Q: Quick rundown of what Claude's Files API covers? I only know it lets you upload stuff.**

Upload is the first step: you send a file of a supported type, then reference it in your messages to Claude. The Files API also covers download and expiration, and the expiration setting is named `expires_in_seconds`. Check the supported types before you design around a particular format. One caution applies to examples you find online or in an existing project: code built on `files-api-2025-04-14` has documented migration steps, so follow those before extending it. Upload, download, expiration, referencing, supported types and the migration steps are all at `https://platform.claude.com/docs/en/build-with-claude/files.md`.